After seeing `` `tool_result` blocks must come before other content ``, the developer of a market-research agent tried a workaround. Her app had placed the line "The survey analysis is back" above the analysis output, so she split the line into a separate `user` message sent directly before the output. The same 400 error returned.

The split changes nothing because the Claude Messages API merges consecutive `user` messages. The analysis output is a late result, which in async tools is a `tool_result` block following an earlier running result of the same call. Text or an image in the `user` message directly before it still counts as coming before that result.

What works is changing the order or removing the content. She can move the line after the results, or drop it from `messages`. Had she kept a single message, moving its `tool_result` blocks ahead of the line would have fixed it.